A regulatory lawyer setting up Anthropic's Claude for Legal tools first has to establish a watchlist, a policy index and materiality. Those three topics are what the regulatory-legal plugin's opening interview covers, and the command that starts it is `/regulatory-legal:cold-start-interview`. For the separate job of managing matter workspaces at the practice level, the plugin provides `/regulatory-legal:matter-workspace`. Both commands come from the GitHub repository anthropics/claude-for-legal.